**Q: `user.id` in Claude Code telemetry identifies the person, doesn't it? I was going to key my reports on it.**

Usually it doesn't. On Claude Code's OpenTelemetry data, `user.id` is an installation-scoped identifier, so it points to an installation of Claude Code rather than to an individual.

One exception exists. In sessions signed in to a Claude apps gateway through `/login`, `user.id` holds the IdP subject, meaning the identity provider's identifier for the user, taken from the token that the gateway issued.

For users signed in with a Claude account, events also include `user.email`, `user.account_uuid`, `user.account_id`, and `organization.id`, which carry the authenticated user's identity.